About 1 minute is the wait between switching on the **Compliance API** toggle and retrying an Activity Feed request on Claude Platform on AWS. A successful retry returns a list, and an empty list still confirms that the Compliance API is now on, though an Access Transparency event can take up to 2 business days to appear. This sequence fixes the 400 error returned while the API is off, `Compliance API is not enabled for this organization`.